At the end of a quarter, a startup's finance-minded cofounder asks the engineering team a plain question about one of their infrastructure subscriptions: what are we entitled to, and how much of it are we actually using? The subscription is ngrok, the service that routes and secures traffic to their apps and APIs, and the engineer who set it up has been using its plugin for Claude.

That same plugin can answer the question. The ngrok listing in the Claude marketplace says: "It can also tell you what your plan includes and what you're using." So the engineer can ask Claude, with the ngrok plugin added, what the team's ngrok plan includes and what the team is currently using, and pass both answers along to the cofounder.